**Restriction vs. ban on a user profile: same thing with different names?**

They differ in how much service remains and whether an end is expected. Both are enforcement actions that Anthropic can place on a Claude Platform user profile, which represents one of your end customers.

A restriction limits how Anthropic serves that customer until the restriction ends. Some of their requests might still succeed in the meantime.

A ban means Anthropic has stopped serving the customer where the ban applies and doesn't plan to serve them there again. It carries no end date, and the end customer can't clear it.

In API responses, the `type` field of each entry in `enforcement_actions` tells you which one you have: `restriction` or `ban`.